**Q: I need a "what's failing right now" board and a log of edits for Claude's Security posture controls. Is that one API call or two?**

You need two sources in the Compliance API. Security posture is the claude.ai page that compares your organization's settings with Anthropic's recommended security controls.

Build the board on the results endpoint, which reports each listed control's result at the moment of the request. It returns no history, so it can't tell you how a control got to that result.

Build the log on the Activity Feed, which answers what changed, when, and who changed it. It records an activity when someone makes, changes, or clears an attestation (a person's recorded statement about a control).